Token use climbs quickly when full webpages and PDFs are fetched, and much of it is wasted if the task calls for only specific information. Typical cases are a single section of a lengthy document, structured data on a page, or the relevant parts of a PDF. The Claude API addresses them by letting Claude filter the download with code it writes and runs before anything reaches the context window. The feature is web fetch dynamic filtering (`web_fetch_20260209` and later), for Claude Mythos Preview and Claude 4.6 or newer models, excluding Azure-hosted Microsoft Foundry deployments.